Bedrock direct, the connection path on which the Claude for M365 add-in calls Amazon Bedrock without intermediaries, adds two domains to the third-party platform (3P) allowlist. At `sts.amazonaws.com`, AWS STS exchanges the Microsoft Entra ID token for temporary Bedrock credentials. `bedrock-runtime.<region>.amazonaws.com` is the inference endpoint, with `<region>` replaced by the configured AWS region. The LLM gateway path has a different requirement: the URL of the organization's own gateway, which is used for inference.